The 1.1x price for US-only inference on Claude 4.6 and later models is tied to `inference_geo: "us"` on three platforms: the first-party Claude API, Claude Platform on AWS and Claude Models on Google Cloud (Anthropic managed). Claude in Microsoft Foundry charges the same multiplier through a different mechanism. The `inference_geo` parameter is not applicable there, and the 1.1x rate attaches to deployments hosted on Azure that use the US Data Zone Standard deployment type, which keeps inference within the United States.